The Anthropic SDKs and the `ant` CLI take over two chores when they call the Usage and Cost Analytics API (beta): they attach the `anthropic-beta: analytics-usage-cost-2026-08-24` header, and they fetch further pages. In PHP the paging runs through `pagingEachItem()`, and in Ruby through `auto_paging_each`. One failure remains yours to handle. If the data refreshes during a read, the paging cursor expires and an SDK iterator can receive HTTP 410. The read must then begin again at the first page.